**Q: I assumed getting a BAA for Claude Enterprise means weeks with sales and a contract our lawyers redline. Is that how it works?**

Not for eligible Enterprise organizations. They can enable HIPAA straight from Claude's organization settings, with no sales or legal cycle. The Business Associate Agreement (BAA) is built into that flow as click-to-accept, so nobody signs and returns a separate document.

Redlining isn't possible through this route, though: the BAA in the self-serve flow is a standard agreement that can't be modified. Only the Primary Owner can accept it, and enabling HIPAA can't be reversed from organization settings, so the BAA and the Implementation Guide must be reviewed before accepting. Some Enterprise organizations can't use the settings flow and see "Enable" grayed out.